A web agency's staging sites are opened with links shaped like `https://user:password@host/`. Reviewing a link-checking run on `claude-sonnet-5-6`, a developer noticed the staging password in the text Claude had read, though she never put it in a prompt.

It came through the URL. The browser toolset in the Claude Python and TypeScript SDKs (beta) passes along each tab URL, each download URL and the URL returned by `navigate` just as the driver wrote them. The SDK does no parsing. Its only edits are replacing line breaks and other control characters with spaces, trimming both ends, and cutting each URL at 4,096 characters.

Usernames and passwords in a URL therefore reach Claude, and so do the contents of a `data:` URL and the path in a `file:` URL. To keep the password out, her driver has to remove it before reporting the URL.